**Using `registerAppTool` to link a tool to its UI**

`registerAppTool`, from the JavaScript MCP Apps SDK, links an MCP tool to an MCP App, the interactive UI shown inside a Claude conversation. It replaces `server.registerTool(` and takes `server` as its first argument. Two additions complete the link: a `_meta.ui.resourceUri` entry in the config naming the `ui://` resource, and a `structuredContent` object in the result.

```js
const DICE_UI = 'ui://quickstart/dice';

registerAppTool(
  server,
  'roll_dice',
  {
    title: 'Roll dice',
    description: 'Roll `count` dice with `sides` sides each. Returns each roll and the total.',
    inputSchema: {
      sides: z.number().int().min(2).max(100).describe('Number of sides per die (2-100)'),
      count: z.number().int().min(1).max(10).default(1).describe('How many dice to roll (1-10)'),
    },
    _meta: { ui: { resourceUri: DICE_UI } },
  },
  async ({ sides, count }) => {
    const rolls = Array.from({ length: count }, () => 1 + Math.floor(Math.random() * sides));
    const total = rolls.reduce((a, b) => a + b, 0);
    return {
      content: [{ type: 'text', text: `Rolled ${count}d${sides}: [${rolls.join(', ')}] total=${total}` }],
      structuredContent: { sides, count, rolls, total },
    };
  },
);
```